**`Agents.Get` and `Agents.Update` under `client.Beta.Bedrock`**

`Get` and `Update` on `client.Beta.Bedrock.Agents` are beta methods of the Anthropic Go SDK that address one agent by a string `agentID`. `Get` takes `anthropic.BetaBedrockAgentGetParams` and calls GET /v1/agents/{agent_id}. `Update` takes `anthropic.BetaBedrockAgentUpdateParams` and calls POST /v1/agents/{agent_id}. Each returns a `*anthropic.BetaManagedAgentsBedrockAgent` together with an `error`.

```go
client.Beta.Bedrock.Agents.Get(ctx context.Context, agentID string, params anthropic.BetaBedrockAgentGetParams) (*anthropic.BetaManagedAgentsBedrockAgent, error)
client.Beta.Bedrock.Agents.Update(ctx context.Context, agentID string, params anthropic.BetaBedrockAgentUpdateParams) (*anthropic.BetaManagedAgentsBedrockAgent, error)
```